**A conversation about moving from computer use to browser use**

Two engineers maintain a form-filling agent on the Claude API. It uses prompt caching, in which a `cache_control` marker (a breakpoint) ends a reusable prefix that runs `tools`, then `system`, then `messages`.

**Ines:** We are building a browser use version next to the computer use one. Do I have to learn new caching rules?

**Tomas:** No. The two toolsets share the same pair of considerations. The marker belongs on the toolset entry, and the presence of screenshots affects the messages cache.

**Ines:** Remind me how we mark the computer use agent today.

**Tomas:** We add this field to the computer use toolset entry in the `tools` array, and the breakpoint lands after the toolset's definition:

```json
"cache_control": { "type": "ephemeral" }
```

Putting it in a member's `configs` entry is not accepted, because the members load together as one definition.

**Ines:** I had drafted it inside `configs` for one browser use member.

**Tomas:** Move it up. Browser use takes `cache_control` on its toolset entry as well, and `configs` is ruled out for the same reason.

**Ines:** What about screenshots? Some of our requests carry them and some carry none.

**Tomas:** Screenshots are images, and going from images present to images absent, or the reverse, invalidates the messages cache. That holds for both agents.

**Ines:** Can I also mark tool results during a batch action?

**Tomas:** A marker on any of the turn's member `tool_use` or `tool_result` blocks is accepted and takes effect at the end of the batch. Several markers in one batch behave as a single breakpoint, yet each counts toward the limit of four per request, so use at most one in any turn.